**"Limit Claude Desktop to allowed organizations (shadow IT)"**

"Limit Claude Desktop to allowed organizations (shadow IT)" is an Enterprise plan control (beta) under "Security" in Organization settings > Organization and access, and it needs Claude Desktop 4.29.0 or later. After a member signs in to the organization in Claude Desktop on a computer, the app on that computer blocks personal accounts and organizations that haven't been allowed, starting the next time it opens. The block isn't permanent. It ends if a member doesn't use the organization on that computer for 30 days, and anyone using the computer can remove it.